**I cut my Claude eval down to the top K most informative cases. Can I compare each new prompt's score on those against my baseline score from the full set?**

No. The trimmed set and the full set are two different populations, so a score from one must not be compared with a score from the other. The K cases were picked for being discriminating, so their average isn't interchangeable with the full set's.

The schedule works like this: the iteration loop runs on the same K cases every round, and those rounds are compared with each other. The full set runs twice in total, once on the baseline and once on the winning variant at the end, and that full-against-full comparison confirms the result.